**`Sandbox not running` in Claude Code**

`Sandbox not running`, listed by the `/status` command in Claude Code, means that Bash sandboxing failed to start. The same is true when the `/sandbox` command shows nothing but the **Dependencies** tab. In either case Claude's shell commands can run unsandboxed, without the sandbox's limits on writes and hosts, even though sandboxing is turned on. Read the reason for the failure that `/sandbox` or `/status` displays, fix it, and then restart Claude Code.